**Q: A colleague told me the football field chart can't be skipped when the initiating-coverage skill sums up its valuation methods. True?**

Your colleague is right. Task 5 (Report Assembly) of the skill, in Anthropic's financial-services repository, marks the valuation football field chart as mandatory for the valuation summary. The file is `task4_charts/chart_32_valuation_football_field.png`, inserted at 6.5 inches wide.

A Valuation Summary table accompanies the chart. Claude is told to read the Valuation Summary tab of the Excel model with the XLSX skill and extract the methods: DCF (discounted cash flow), Comps (comparable companies) and, if applicable, Precedent Transactions. The Word table's columns are Method, Low Case, Base Case, High Case, Weight and Weighted Value.